A solar installer's developer is puzzled: a plain Anthropic access event, with no extra fields at all, fails the scheduled check, while a similar event from months earlier passes.

The likely cause is the leaf version. In the Access Transparency transparency log (beta), a leaf is an event's log entry, and it begins with a version byte. Anthropic's verifier `axt-verify` rebuilds version `0x01` in every release, but version `0x02` only in `v0.2.0` and later.

```bash
axt-verify version
```

That command prints the release in use. Once the log writes a version that the release does not rebuild, it reports every event whose leaf has that version as a verification failure, with exit status `1`. This happens even when the event has none of the version's optional fields, such as `user_profile_id` in `0x02`. Leaves of versions that the release rebuilds verify as before.